**The final revision of a promoted MCP extension**

A Model Context Protocol (MCP) extension keeps a role after it is promoted into the core specification. When the promotion lands in protocol revision R, the extension's final revision continues to define the feature for all protocol revisions earlier than R. A client that still supports those earlier revisions should therefore keep advertising the extension in its `extensions` capability field. The feature is core behavior only for requests that declare R or later.